An effective spend limit, in the Spend Limits API for Claude Enterprise, is the limit that applies to a member's spend. It is resolved from a hierarchy of scope levels. A member who has no per-user override inherits a limit configured at another level: their group (if the organization uses group-based limits), their seat tier, or the default for the whole organization.